**Anthropic's daily storage check can disagree with your writes in both directions**

Anthropic's daily check of a customer-owned storage bucket on the Claude API can fail while writes work, and it can pass while some access is broken. A changed setting, such as an added lifecycle rule, fails the check even though objects still land. In the opposite case, only the IAM roles for Transcripts and Safety Cases fail. Then `status.healthy` might not change, and Claude API organization webhooks (beta) might send neither `external_storage.failed` nor `external_storage.recovered`. Watching the bucket for Transcripts and Safety Cases objects is up to you.